**What exactly is a `file_id` in the Claude API, and how do I get one in Go? Is it just the filename I uploaded with?**

It isn't the filename. The `file_id` is the identifier that message requests use to reference a file stored with the Files API, and you read it from the upload's result. In the Claude API Go SDK, `client.Files.Upload` returns metadata whose `ID` field holds that value:

```go
meta, err := client.Files.Upload(ctx, anthropic.FileUploadParams{
    File: anthropic.File(f, "upload_me.txt", "text/plain"),
})
if err != nil {
    log.Fatal(err)
}
fmt.Println(meta.ID)
```

Use `meta.ID` as the `file_id` in subsequent message requests. If the file was uploaded with an expiry, a message that references it after it expires fails. Calling `client.Files` without a beta header needs SDK 1.65.0 or later.